The `/draft-offer` skill in Anthropic's HR plugin advises being specific about equity when drafting an offer letter for a new hire. It names three things to state: the share count, the current valuation method, and the vesting schedule. This is the second of the skill's three tips, between the advice to include total compensation and the advice to personalize the letter.